Generating a bill of materials and testing one are both tasks that a Claude user can find in the Snyk Security plugin's marketplace listing. Two kinds are covered: Software Bills of Materials and AI Bills of Materials. The listing groups the two under a single supported scanning type and labels it with their abbreviations, SBOM/AIBOM.